**Does Claude load everything in my Agent Skills up front? I'm worried about filling the context window.**

No. An Agent Skill, a directory of instructions and optional files that Claude uses when relevant, is loaded in stages through a design called progressive disclosure. Level 1 is the metadata, which is always loaded at startup. Level 2 is the set of instructions in the body of `SKILL.md`, which comes in when a request triggers the Skill. Level 3 and beyond covers bundled resources and code, which Claude brings into play only as the task needs them. The effect is that, at any moment, the context window holds only material relevant to the work in progress.